Delegating subtasks, reporting results and running shell commands are the three jobs that need tools in Anthropic's Python orchestration mode example for the Claude API (`claude-opus-5-6`). Delegation and reporting use custom tools, so the developer writes a `name`, `description` and `input_schema` for both `Workflow` and `report_findings`. Shell access uses a tool that Anthropic defines, though the application still carries out the commands on the local machine, unsandboxed. Its whole declaration is `{"type": "bash_20250124", "name": "bash"}`.